# Test plan for a Python swap function

This plan covers a chat service that uses background compaction with the Anthropic Python SDK and Claude Opus 5.6 (`claude-opus-5-6`). Background compaction is a beta Messages API feature: a summary request runs while the conversation continues, and the returned compaction block later replaces the messages that were summarized. The code under test:

```python
def swap_in(history, summary, sent):
    if summary.stop_reason == "compaction":
        history[:sent] = [{"role": "assistant", "content": summary.content}]

# top of each turn
if pending is not None and pending.done():
    swap_in(history, pending.result(), sent)
    pending = None
```

Here `pending` is the future for the open compaction request, and `sent` is the number of messages that the request held.

**Case 1: a block arrives.** Start with nine messages and `sent = 6`. Expect four entries afterward: the returned message, then messages 7 to 9.

**Case 2: no block arrives.** Supply a response with any other `stop_reason`. Expect all nine messages, unchanged and in order. The ordinary compaction loop treats such a response identically.

**Case 3: another attempt after case 2.** Assert that `pending` is `None`. The finished request no longer blocks anything, so the next size check is allowed to submit a fresh compaction request.

**Case 4: the beta is present.** Assert that the `client.beta.messages.create` calls pass `betas=["compact-2026-09-04"]`, and that the summary call passes `compaction={"type": "summarize"}`.

**Where to run live tests.** Claude Opus 5.6 is listed for background compaction on the Claude API, Amazon Bedrock (bedrock-runtime), Claude Platform on AWS, Claude Models on Google Cloud (Google managed) and Microsoft Foundry (hosted on Anthropic). Leave Amazon Bedrock and Microsoft Foundry (hosted on Azure) out of the Opus 5.6 test matrix, because the model is not listed on either.